# Troubleshooting hooks and settings in Claude Code

These entries cover changes that shipped in Claude Code 2.1.281 on September 23, 2026. Confirm the installed version with `claude --version` before relying on them.

## A hook fails and it isn't clear which plugin owns it

Read the error text. Version 2.1.281 made plugin hook-failure errors name the offending plugin.

## A plugin's hook breaks when the plugin path contains a space

The likely cause is a shell-form hook (one written as a shell command) that uses `${CLAUDE_PLUGIN_ROOT}` without quotes, which breaks on such paths. The release added a warning for this to the validator:

```bash
claude plugin validate
```

Put quotes around the variable in the hook command to fix it.

## A hook needs editing, but its location is unknown

Open `/hooks` and view the hook's detail screen. That screen used to point at settings.json in every case. The release changed it to state what kind of hook it is and where to change it.

## A variable under `env` in settings seems to have no effect

A settings `env` variable is ignored when the session's launch environment already sets it. Look in the debug logs, which were improved in 2.1.281 to name each variable ignored for that reason.

## `/batch` is needed outside a git repository

Before this version, `/batch` ran only inside a git repository. Version 2.1.281 also let it run where a WorktreeCreate hook provides the worktrees for its agents, so check whether such a hook is configured.